**Reliable knowledge cutoff, model by model**

"Reliable knowledge cutoff" names the date through which a Claude model's knowledge is most extensive and reliable.

| Model | Reliable knowledge cutoff |
| :-- | :-- |
| Claude Opus 5.6 | October 2026 |
| Claude Sonnet 5.6 | October 2026 |
| Claude Fable 5.2 | June 2026 |
| Claude Haiku 5.5 | June 2026 |

The four models split evenly between two dates that are four months apart.